**My understanding is that Claude can only read Buffer templates and tags, and I'd still have to make or edit them by hand. True?**

No, the tool list goes beyond reading. The plugin for Buffer, the social media tool in the Claude Marketplace, has five tools for post templates and five for tags, and each set covers getting, listing, creating, updating and deleting. The template tools are `get_post_template`, `list_post_templates`, `create_post_template`, `update_post_template` and `delete_post_template`. The tag tools are `get_tag`, `list_tags`, `create_tag`, `update_tag` and `delete_tag`. Buffer's listing presents reusable templates and tags as the way to keep content organized.